**Q: I've run long multi-turn conversations on the Claude API for a while. I assume I can leave the `diagnostics` object off normally and add it only on the turn after I notice a cache miss. Right?**

No, that isn't how Anthropic says to use cache diagnostics. The `diagnostics` object should go on every turn of your Messages requests, with `previous_message_id` set to `null` on the first turn. The reason is that a fingerprint is stored only for requests that include the object, so any earlier turn sent without it has no stored fingerprint. Cache diagnostics works by comparing consecutive requests to find where the prompt prefix diverged, so include the object from the first turn onward.